When several policies on a Claude apps gateway match the same developer, an admin may want all of them to take effect instead of just the first match. Claude Code 2.1.316 made that possible: the matches are stacked so that a policy is merged over those that come below it in the list. The setting that turns this on is `managed.policy_mode: layered`.